An engineering manager at a logistics firm, Rafael, has been handed two Datadog keys from a service account and told to "hook them up" so that Claude can help debug in the team's channels. He is an admin but has never done it.

The place for this is the connector list in Claude Tag:

1. Go to **Organization settings > Claude Tag > Claude's connectors** and click **Add**.
2. Select the Datadog entry for his Datadog account's site. A key only works against its own site's API host.
3. Fill in **Claude's API key** and **Claude's application key**, and leave the Datadog plugin box selected if it's offered.
4. Click **Connect** to save.

The first credential added for a service from this tab is on in every workspace and channel once saved, so Rafael should settle any narrower reach before clicking **Connect**.